**Tracing a deck from creation to retrieval**

Slides that Claude generates with Anthropic's PowerPoint Agent Skill start out as a file saved in the place where they were built: the code execution container. Getting them into an application requires something that identifies that saved file, and the Messages API response provides it. Among the returned content is a reference to the file containing a file ID, and the Files API download takes this file ID as its input.